**Worked example: counting input tokens against ITPM on the Claude API**

ITPM, input tokens per minute, is one of the Messages API rate limits. By default it counts only uncached input, so the three input token fields have to be read separately when prompt caching is in use.

| Field | Meaning | Counts toward ITPM |
| --- | --- | --- |
| `input_tokens` | Tokens after the last cache breakpoint | Yes |
| `cache_creation_input_tokens` | Tokens being written to the cache | Yes |
| `cache_read_input_tokens` | Tokens read from the cache | No |

The full size of a request's input is the sum of all three:

```text
total_input_tokens = cache_read_input_tokens + cache_creation_input_tokens + input_tokens
```

**One request.** A 200k-token document is cached and a user asks a 50-token question about it. The API reports `input_tokens: 50`, while the total input is 200,050 tokens. When the document is read from the cache, only the 50 question tokens are charged to ITPM. The API estimates this usage as the request begins and adjusts the estimate during the request to match the input tokens actually used.

**One minute of traffic.** Take an ITPM limit of 2,000,000, which is the Start tier figure for every Claude Opus, Sonnet, and Haiku row in the limit tables. At an 80 percent cache hit rate, the 2M uncached tokens come with 8M cached ones, for 10,000,000 total input tokens per minute. Those 8M tokens are still billed, at the cache read rate, a fraction of the base input price that differs from model to model.

For larger tiers, the same Opus, Sonnet, and Haiku rows allow 5,000,000 ITPM on Build and 10,000,000 on Scale.